# How to Add Typed Output to an MCP Tool

The `build-mcp-server` skill, part of the `mcp-server-dev` plugin in the anthropics/claude-plugins-official repository, includes a tool-design reference for people building MCP (Model Context Protocol) servers. It says that putting `JSON.stringify(result)` in a text block works as a way to return data from a tool. It also points out that the MCP spec has first-class typed output, made of `outputSchema` plus `structuredContent`, and that clients can validate it. Adding typed output in TypeScript takes three steps.

**1. Declare the shape of the result.** In `server.registerTool(...)`, place an `outputSchema` beside `inputSchema`. Both are written as Zod fields such as `z.string()` and `z.number()`.

**2. Return the data as `structuredContent`.** The handler passes the data object itself in this field, without converting it to a string.

**3. Keep a text copy in `content`.** The reference says always to include this fallback, because not all hosts read `structuredContent` yet. The copy uses the default content type, `{ type: "text", text: string }`.

The reference's `get_weather` example shows all three steps together:

```typescript
server.registerTool("get_weather", {
  description: "Get current weather",
  inputSchema: { city: z.string() },
  outputSchema: { temp: z.number(), conditions: z.string() },
}, async ({ city }) => {
  const data = await fetchWeather(city);
  return {
    content: [{ type: "text", text: JSON.stringify(data) }],  // backward compat
    structuredContent: data,                                    // typed output
  };
});
```

The same `data` value therefore appears twice in the result. The serialized copy is there for backward compatibility, and the typed copy is the one described by the schema: a numeric `temp` and a string `conditions`.